**Q: New to Claude connectors here. I keep seeing `oauth_anthropic_creds` mentioned. What is it, and how do I use it for my remote MCP server?**

A: `oauth_anthropic_creds` is the authentication type for OAuth 2.0 with Anthropic-held client credentials. It is supported for remote MCP servers, and you use it by entering your OAuth client in the developer portal. It also serves as the consent-gated alternative to a machine-to-machine `client_credentials` grant, which Claude doesn't support. One limit matters if your server URL differs by customer: on a listing, this type works with the Universal URL and Multiple URLs options but not with a URL pattern.